To rank technical debt so that easier fixes rise, one method adds an item's Impact and Risk scores and multiplies the sum by six minus its Effort score, with all three scored from 1 to 5. At Impact 3 and Risk 3, an Effort of 1 yields 30 while an Effort of 5 yields 6. Written out, the calculation is:

```
Priority = (Impact + Risk) x (6 - Effort)
```

It comes from the `tech-debt` skill in the Engineering plugin of Anthropic's anthropics/knowledge-work-plugins repository.